**A dry-run flag for an Admin API key audit**

`APPLY = False` is the dry-run switch in the Claude Cookbook's Admin API key audit, written with the Anthropic Python SDK (`anthropic>=1.1.0`, admin credential). It prints the `flagged` keys without changing them, and setting it to `True` deactivates them. Read the list before flipping it. A deactivated key starts failing requests immediately, and a rule such as "no expiry" flags a key even when it serves production traffic.

```python
APPLY = False
for key in flagged:
    if APPLY:
        key = client.beta.organization.api_keys.update(key.id, status="inactive")
    print(f"{key.name:<28} -> {key.status}{'' if APPLY else ' (dry run, unchanged)'}")
```